**Q: What do the bracketed labels on citations from wage-hour-qa mean? Which should I check first?**

They record where each citation came from. The wage-hour-qa skill in the employment-legal plugin (anthropics/claude-for-legal) requires one on every citation:

- `[Westlaw]`, `[CourtListener]` or the MCP tool name: retrieved from a legal research connector
- `[web search — verify]`: found by web search
- `[model knowledge — verify]`: recalled from training data
- `[user provided]`: supplied by the user

Start with the citations tagged `verify`, because the skill says they carry higher fabrication risk and should be checked first. The skill also tells Claude never to strip or collapse the tags.